People with a Claude account on any of six plans (Free, Pro, Max, Ultra, Team or Enterprise) can use that account to sign in to a protein database plugin in the Claude marketplace. Hourly limits apply to its use, and the plugin currently carries beta status. That plugin is mgdb, the metagenomic database, which covers proteins from genomes and metagenomes in public sequence archives.